If an application rewrites an earlier turn in a conversation with Claude Fable 5.2, thinking blocks, which carry the model's thinking, become invalid. Developers whose code modifies conversation history before sending the next request to `claude-fable-5-2` need to account for that effect. On Claude Platform, this behavior goes by the name preserved thinking.